**Q: I tried connecting Microsoft 365 in Claude and got "Authorization with the MCP server failed" plus a code starting with ofid_. What now?**

For Claude's Microsoft 365 connector, that message with an `ofid_` reference code is one of the ways a Microsoft Entra Conditional Access block appears. Conditional Access is the set of sign-in policies that your organization defines in its Entra tenant. Keep the code, because Anthropic's Support team can look it up. Your Entra admin can also check the non-interactive sign-in logs for a blocked request.

This reading applies to the Microsoft 365 connector with a work or school account. If a different Claude connector shows an `ofid_` code, the code alone doesn't mean that Conditional Access is the cause.